By default, a Claude Messages API request carries the entire conversation history. A developer who wants later requests to contain only the new messages can have the API hold the conversation instead. That storage is best-effort and brief: expect expiry 5 minutes after the most recent response the API stored, with deletion at most 1 hour after last use. The feature that provides this is message threads, which is in beta.